# Design note: governing Claude Code auto mode in a Team or Enterprise organization

**What developers get by default.** Auto mode is available to Team and Enterprise organizations without any action from an administrator. From Claude Code v2.1.283, it is also the built-in permission mode in which interactive terminal and VS Code sessions start, on every plan and provider.

**What it does.** Routine permission prompts are replaced by a classifier model, which examines actions before they run and stops the ones it judges risky. Its targets are actions that reach beyond the request, touch unrecognized infrastructure, or follow hostile content that Claude read. This is not a safety guarantee. Auto mode suits tasks whose general direction the developer trusts, and sensitive operations still need review.

**Model constraints.** Neither plan nor provider rules auto mode out, but the model can. Supported models are Haiku 5.5, the Fable models, Claude Sonnet 4.6 or later, and Claude Opus 4.6 or later. Each of Opus 4.6, Sonnet 4.6, and Haiku 5.5 needs a minimum Claude Code version on Bedrock, Agent Platform, Foundry, and Claude apps gateway sessions.

**Option A: turn it off.** An administrator adds this to managed settings:

```json
{
  "permissions": {
    "disableAutoMode": "disable"
  }
}
```

**Option B: keep it, and prepare for February 16, 2027.** For auto mode to keep working from that date, update Claude Code to v2.1.345 or later and confirm that sessions use server-side classifier review, in which Claude Code asks the server to check the actions sent for review. Without those steps, developers can meet a permission prompt or a denial where auto mode would have checked the action.